**Giving a summary of 100,000 tokens enough space**

Condensing a conversation of 100,000 input tokens can call for a lengthy summary. With threshold compaction on the Claude API (beta header `compact-2026-01-12`), the room available for that summary comes from the request's ordinary output limit. A small limit chosen for terse chat replies restricts the summary too. Requests that carry the `compact_20260112` edit should therefore set a roomy `max_tokens`; Anthropic's Python examples use 16000.

```python
response = client.beta.messages.create(
    betas=["compact-2026-01-12"],
    model="claude-opus-5-6",
    max_tokens=16000,
    messages=messages,
    context_management={"edits": [{
        "type": "compact_20260112",
        "trigger": {"type": "input_tokens", "value": 100000},
    }]},
)
```